Claude for Microsoft 365, which places Anthropic's Claude inside Excel, PowerPoint, Word, and Outlook, works with the templates and formatting a user already has. Claude inherits four kinds of conventions: heading styles, slide masters, formula conventions, and numbering. A user can also edit one section without disturbing the rest.